**Troubleshooting team collaboration in Claude projects and Claude Design**

These entries cover shared marketing work in Claude projects, which hold reusable files and instructions, and in Claude Design, which lays out designs beside a chat.

*A teammate can't open my design.* A design stays closed to other people until you share it. Click Share, add the people you want, such as the brand lead and growth lead, and give them edit access. They can then change the design directly or leave comments asking Claude to make a change.

*I left a comment and Claude did nothing.* Check how the comment was posted. The sequence is to click Comment, click the part of the design you mean, write the change, confirm that Send to Claude is checked, and post. When Claude still doesn't respond, paste the comment into the chat where the design was made.

*I can't share my project with the team.* Two conditions apply. Project sharing is available on Team and Enterprise plans. In addition, the Project coordinator switch, if you see one while creating the project, has to be off. The creation flow is Projects, then New project, then naming the project with that switch off, then Create project.

*Colleagues can see a file that wasn't meant for them yet.* Sharing a project lets the team write from the same files, and everyone it is shared with can open those files. Embargoed material that they shouldn't see yet has to be kept out of a shared project.